During a security review of a tablet app for electricians, someone notices that each device stores its company's Anthropic-issued customer ID and sends it to the backend, which forwards it to Claude unchanged. Anyone who edits that value could make their traffic look like another company's.

That ID identifies a Claude API user profile, the record that lets Anthropic separate one end customer's requests from another's. It starts with `uprof_`. The backend should never accept it from anything the client sends. It should identify the signed-in company, read the `uprof_` ID from its own customer record, and send that in the `anthropic-user-profile-id` header.

The recommended pattern is to set the ID in one shared place, such as your gateway or API client wrapper. For the electrician app, that means one wrapper does the lookup and every feature calls Claude through it.